**Q: Writing a runbook for our self-hosted Claude Managed Agents workers. Who owns the sandbox image and the key lifecycle, us or Anthropic?**

Your team owns both. Running a self-hosted sandbox in Claude Managed Agents (beta) makes you the operator of the worker hosts, so hardening the sandbox image belongs in your runbook. So do storage and rotation of the environment key, the credential that you generate in the Claude Console and that your worker authenticates with. Two more operator tasks deserve entries: network egress control and isolation between sessions. One caveat on the key: on Claude Platform on AWS and Claude Models on Google Cloud (Anthropic managed), the worker uses the platform's credentials and has no environment key.